A parser is half written at a wholesale bakery supplier, where a developer logs what comes back each time she checks or changes Claude's Slack add-ons. She has stubbed out two response classes, one per operation, and a field called `active_count`.

One class is enough. In the Claude Tag API (beta, Claude Enterprise organizations only), reading and updating the plugins of a Claude Tag Bundle, which gives Claude tools in Slack, both return this shape:

```json
{
  "type": "bundle_plugins",
  "bundle_id": "capp_011CZkZjLP1cWxj5EtMmdgbq",
  "plugin_ids": ["plugin_01Hq3vX8kZcN2mB7pR4tY9wL"]
}
```

The `bundle_id` names the Bundle, and `plugin_ids` is the array of plugin IDs; after an update it holds the new list. Her `active_count` would mislead if it came from the array's length, since the list can hold plugins that don't load, deleted ones among them.